**Background hooks in a runner host's `settings.json`**

Background hooks in the host's `settings.json` began running on a Claude Code self-hosted runner even when a project listed the same hook. The change was part of Claude Code 2.1.345 (December 10, 2026). A hook that appears both on the host and in the project can therefore run twice, so list it in one place.